**Challenge or verifier in the redirect?**

*I keep mixing these up. For Sign in with Claude, which PKCE value travels in the browser URL, and can I send it unhashed?*

The challenge goes in the URL, and it has to be hashed. Sign in with Claude (beta) requires Proof Key for Code Exchange (PKCE) with `S256`. The code verifier is a random value that your back end creates for the sign-in. The code challenge is its `S256` hash. In Python with `authlib`:

```python
import secrets
from authlib.oauth2.rfc7636 import create_s256_code_challenge

code_verifier = secrets.token_urlsafe(64)
code_challenge = create_s256_code_challenge(code_verifier)
```

Put `code_challenge` and `code_challenge_method=S256` in the authorization request. Keep the verifier out of that URL, store it with the browser session, and send it only in Step 3, when your back end exchanges the code for the ID token.